Late in a patch to the Anthropic TypeScript SDK, a backend engineer named Tomasz hits a lint warning and a type error on the same function. The fastest way out would be a comment that quiets the linter and a cast that gets past the compiler.

The `CLAUDE.md` guide in anthropics/anthropic-sdk-typescript points him the other way. It says to rarely silence a checker, because a suppression usually means the code is doing something wrong. The code or its types get fixed first. If a suppression does stay, it names the rule it silences and has an obvious reason.

The cast gets similar treatment. The guide states that type safety comes first: going around the type system is occasionally necessary, but it usually signals that something should be restructured. Tomasz therefore looks at reshaping the function before he considers either shortcut.